**Q: Is there a command-line way to test login plus a tool call against my OAuth-protected MCP server?**

Use the MCP Inspector in CLI mode. It needs Node.js 22.23.4+, 24.22.1+, or 26.12.1+. This single command runs the full OAuth login flow against a Model Context Protocol (MCP) server over HTTP and then calls a tool named `add` with `a=2` and `b=3`:

```bash
npx @modelcontextprotocol/inspector --cli http://localhost:3000/mcp --transport http \
  --protocol-era modern \
  --client-metadata-url https://app.example.com/oauth/client-metadata.json \
  --method tools/call --tool-name add --tool-arg a=2 b=3
```

The `--protocol-era modern` flag makes the Inspector use the 2026-07-28 protocol. The value of `--client-metadata-url` is the address of a client metadata document that you host, so replace the example URL with your own.